**Family aliases and model versions for subagents**

A model alias on a Claude Code subagent selects, by default, the version that the alias points to. A family alias such as `opus`, given in the `model` field or the per-invocation parameter, behaves differently when the parent conversation runs a model of the same family: the subagent then uses the parent's model. With the main conversation on `claude-opus-4-7`, a subagent with `model: opus` runs on `claude-opus-4-7`. A full model ID in the `model` field selects another version:

```yaml
model: claude-opus-5-5
```